**`.claude/commands/` in Claude Code**

`.claude/commands/` holds single-file commands for Claude Code. The filename becomes the command name, so a prompt saved as `.claude/commands/deploy.md` runs as `/deploy`. A command is invoked with `/command-name` or when Claude matches the task to it. For a new command, use a skill, which can bundle reference docs, templates or scripts alongside the prompt.